**ProxyJump and proxy command SSH connections in Claude Desktop Code**

SSH connections in Claude Desktop's Code that go through a proxy command or a jump host (ProxyJump) were changed in v4.4212.0 (2026-10-29). On Mac and Linux, where the SSH config sets no ConnectTimeout, such a connection gets a longer second try so that a slow route has time to come up. The sign-in dialog for a jump host also stopped closing after 30 seconds.